**I read that Bun was rewritten in Rust with Claude Code and shipped to production in under two weeks. True?**

Half true. Anthropic's May 28, 2026 announcement reports that Jarred Sumner ported Bun from Zig to Rust using dynamic workflows, the Claude Code feature that runs many subagents in parallel. It took eleven days from first commit to merge, produced roughly 750,000 lines of Rust, and passed 99.8% of the existing test suite. The production part is mistaken: Anthropic described the port as not yet in production when it published that post.